**Nothing in main.log for my design system**

*So I rolled out our brand templates as a plugin for Claude Desktop on third-party (3P), and they don't appear. I searched `main.log` in the logs folder for the plugin's name and got zero hits. No error at all. What now?*

An absent log line leaves three things to check for the design system:

1. **Spelling.** The entry is written `plugin@marketplace`, with both names from marketplace.json, for example `acme-design-system@acme-brands`.
2. **Access.** The computer must be able to fetch the repository.
3. **Switches.** Artifacts must be on, together with Design, Slides, or both. In MDM or a bootstrap server, that means `artifactsEnabled` plus `artifactsDesignEnabled`, `artifactsSlidesEnabled`, or both set to `true`.

Users also see a changed list of design systems only once they restart Claude Desktop.